Error handling for Claude's on-demand compaction (beta header `compact-2026-09-04`) can't rely on a code being present. A summarization request, or a later one carrying the summary block, may fail outright, and parameter errors such as an incompatible field come with message text alone. Most 400 messages state what to remove or resend; only some are accompanied by an `error.details.error_code` prefixed `compaction_`. Retry when the server hits a passing problem creating or reading a block, which arrives as 529 `overloaded_error` with the code `compaction_unavailable`.